Three tasks in a Claude Console organization on Claude Platform share one prerequisite: managing users, provisioning a Console Admin API key (the `sk-ant-admin...` credential for the Admin API), and obtaining an access token with the `org:admin` scope as a user. The roles `user`, `claude_code_user`, `developer` and `billing` don't meet it. The fifth role, `admin`, does, and its holder also has all the permissions of those other four roles.